**I'm starting an Anthropic Go SDK tool runner from a compaction summary produced somewhere else. The summary says a tool was removed, so the runner will block it too, won't it?**

It won't. When the conversation starts from a `compaction` block made elsewhere, and its `tool_changes` removes a tool that you also pass to the runner, the API applies the removal for the model only. The runner does not refuse that tool locally. To make the runner match, call `RemoveTools` for it:

```go
runner.RemoveTools(dbQueryTool)
```

From then on, a call to that tool gets the "not found" error result until you pass it to `AddTools` again. `RemoveTools` requires the `inline-tools-2026-09-15` beta, which you must list in `Betas` because the runner does not add it.